**During a key rotation, does the self-hosted Claude Managed Agents server push new public keys to our web host by itself?**

It doesn't, so publishing is your step. `agent_identity.published_key_files` holds the paths of extra PEM public keys for the key set, and it is the setting to use when you rotate the agent identity signing key. The list reaches your web host only after you give it to `export-issuer` and publish the files from `export-issuer` again. If more than one URL serves your keys, update the key set at each of them after every key change.

Listing a key also has no effect on signing. The server doesn't sign with a key merely because it is in that list. The signing key is the one in `key_file`, `key_secret`, or `kms_key`.